# Briefing: easel brings charts to the Claude Code terminal

**The announcement.** On November 20, 2026, Anthropic's changelog carried an entry titled "Claude Code can now draw charts in the terminal." The entry lists its surface as the CLI, the command-line interface of Claude Code, and files it under the Engineering department.

**The component behind it.** The charts come from easel, which Anthropic described as a new built-in mod. Easel is part of Claude Code itself, and it is what draws the charts that appear in the terminal. The illustration published with the entry shows a Claude Code terminal in which a prompt asks for a chart and blue bars rank five regions.

**Availability as announced.** Anthropic stated three conditions, which cover both easel and the charts it draws:

| Condition | What Anthropic listed |
|---|---|
| Version | Claude Code 2.1.330 |
| Plan | Pro and Max plans, and eligible Team and Enterprise plans |
| Operating system | macOS and Linux |

**Reading the plan condition.** The four plans are named in two groups. Pro and Max appear with no qualifier. Team and Enterprise appear with the word "eligible," so availability on those two plans is stated only for the eligible ones. The two operating systems named for easel, macOS and Linux, are listed once for all of these plans.